After an outage, a site reliability engineer is assembling a timeline and wants to know when a teammate posted a Slack message that a Claude remote session received. The Compliance API's Retrieve remote session messages endpoint gives this time on entries whose `delivery` has `type` `poll_event`, the object for events delivered to a session.

The field is `sent_at`, an RFC 3339 timestamp as the server recorded it. For a Slack message, it is when the message was posted. For an event from a source the session subscribed to, it is when the event was delivered. The entry's own `created_at` field has a different meaning: when the message was recorded. Her timeline script should read `delivery.sent_at` for the posting time and handle a missing value, since `sent_at` is null when the server recorded no time.